# How to write the prompts in a discernment nudge

Anthropic's `discernment-nudge` skill (anthropics/skills on GitHub) instructs Claude to end some answers that a user may act on with a short set of follow-up questions, called the nudge. These steps cover how the questions themselves are written.

1. **Find something concrete.** Every prompt has to reference an item from the answer just delivered: a number, a named step, an assumption.

2. **Give each prompt one of three jobs.**
   - It can point at a *fact or figure* and ask how to check it, or how it compares to the user's own data. The skill's example is "How do these CPL estimates compare to benchmarks in my specific vertical?", which targets estimates given in the answer.
   - It can point at a *reasoning step or assumption* and invite the user to probe it, as in "Walk me through why you prioritized webinars over content — what assumptions does that rest on?"
   - It can point at *missing context* that the answer had to guess at, as in "I didn't mention my state — does the security-deposit rule change by jurisdiction?"

3. **Discard anything generic.** A line such as "Can you verify those facts?" could follow any answer at all. According to the skill, prompts like that defeat the purpose, because "the value is in the specificity."

4. **Stop at two or three.** The prompts are questions the user could send back to Claude, and three is the ceiling.